**Where does the Issuer value come from?**

*Beginner question. I'm gathering OAuth values for a connector to our tunneled MCP server in Claude Enterprise. Do I make up the Issuer, and must I open a firewall port for it?*

Neither. Copy the `https://` issuer identifier that your authorization server already puts in its metadata and tokens. The metadata is usually at `/.well-known/oauth-authorization-server` or `/.well-known/openid-configuration`. In **Tunnel OAuth configuration**, the connector setting that holds the sign-in URLs for an MCP tunnel, Claude treats **Issuer** as something to validate against and makes no connection to it. An address that exists only inside your network, like `https://sso.example.corp:8443`, is therefore acceptable, and this field calls for no firewall change.